**What does the Beckett plugin in the Claude marketplace actually cover? Is it just another notes app?**

Notes are one part of it, but Beckett covers more than that. Its listing in the Claude marketplace, at claude.com/marketplace/plugins/beckett, describes "notes that organize themselves" and then names several other kinds of personal information the plugin holds: tasks and reminders, a calendar, grocery lists, recipes and meal plans, watchlists, birthdays, and habits. So a person could keep a recipe, a weekly meal plan and the matching grocery list in Beckett, alongside a friend's birthday and a habit they are tracking.